Does a passed expiry time prove that an uploaded file's data is gone from Claude Platform? It should not be treated as that proof. An expired file can no longer be referenced in a message, but the expiry setting carries no deletion guarantee. The "File expiration" part of `https://platform.claude.com/docs/en/build-with-claude/files.md` is the reading to do before basing data handling on the Files API's `expires_in_seconds` parameter.